# Review: a colleague's plan for a first Claude Cowork task

**The plan as submitted**

1. Make a folder of dummy files to test with, or else add my whole documents folder.
2. Connect Slack and work out how to tell Claude where to search.
3. Ask Claude for a summary and file it away.

**Comment on step 1.** Both options weaken the test. Cowork is only as useful as its context, so toy files won't show what it can do. The entire documents folder is more than Claude needs. Pick a folder for one project you would be working in this week, with its source materials, relevant documents and templates. If the live folder feels premature, copy the contents into a new folder and point Claude at the copy.

**Comment on step 2.** One connected app is right for a first task, ideally the one where most of your work context lives. Once a connector (Claude's link into that app) is on, mention it naturally, as in "Check what the team said in Slack about the launch". With email connected, "find the customer follow-up email from last quarter" works the same way. Claude knows where to look.

**Comment on step 3.** Ask for a brief that says what the folder contains, how the documents relate to one another, and what is surprising. Then read it against your own knowledge and record what Claude caught, missed or got wrong.

**An addition about deletions.** Whichever permission mode you use, "Ask before acting" or "Act without asking", Claude will ask before permanently deleting a file, and the prompt cannot be skipped.